An agent that disables thinking, forces tool calls, reuses thinking blocks, drives a computer and consults an advisor model touches every point that broke when Claude Sonnet 5 was succeeded. Both the `disabled` thinking type and a forced `tool_choice` come back as 400 errors. Its thinking blocks belong to one model and one conversation. For computer use on the Claude API or Google Cloud, `computer_toolset_20260801` is required. An advisor set to Claude Opus 4.7, Claude Opus 4.8 or Claude Sonnet 5 is rejected. These are the five breaking changes of Claude Sonnet 5.5.